**A data dependency when scoring the K-12 rubrics**

Some rubric criteria in Anthropic's k12-teacher-skills repository cannot be scored accurately against real model outputs without access to a particular dataset. These are the criteria that reference specific content drawn from it, for example standard progressions, IM misconceptions or learning components. The repository's skills themselves depend on the same curated, structured collection of academic standards, learning progressions, misconceptions and high-quality instructional materials. That dataset is Learning Commons' Knowledge Graph, abbreviated KG.